# Decision Guide: Will `/rewind` Undo a Subagent's Edits in Claude Code?

Claude Code saves checkpoints, which are restore points for the files Claude edits, and `/rewind` returns your code to them. Subagents complicate this. A subagent works with Claude's file editing tools, yet Claude Code usually doesn't record its edits in your session's checkpoints. The way the subagent runs decides the outcome.

**1. Is it a skill with `context: fork` that ran in the foreground?**
Rewind normally. A foreground forked skill modifies your working tree during your own turn, so its edits are restored as usual. A fork runs in the foreground when you set `background: false`, and a few situations put it there whatever the setting says.

**2. Is it a forked skill that ran in the background?**
Background is the default. Rewinding brings back only files that Claude had already edited in your conversation.

**3. Is it a background `/code-review --fix` run, or any other subagent?**
The same restriction applies as in case 2.

**4. In cases 2 and 3, did the subagent edit files Claude hadn't already edited in your conversation?**
Those edits remain after the rewind. Revert them with version control, such as Git.

| How the subagent ran | Files Claude had already edited | Other files |
|---|---|---|
| Foreground forked skill | Restored | Restored |
| Any other subagent | Restored | Left as the subagent changed them |

Checkpoints exist for quick, session-level recovery rather than as a substitute for version control. Git remains the tool for commits, branches, lasting history and collaboration, and it also covers the subagent edits that a rewind leaves behind.